An engineering manager, Hannah, has been estimating token consumption in her Claude Code sessions from message lengths. She wants real numbers for each request, along with which model replied.

A Claude Code mod gets them from a `turn.step` hook, a JavaScript async generator that runs for each request Claude Code sends to the model. In the finished result, `result.usage` holds the token counts the Claude API reports for that request: `input_tokens`, `output_tokens`, `cache_read_input_tokens`, and `cache_creation_input_tokens`. It also includes the `model` that answered.

```javascript
on('turn.step', async function* ($, e, next) {
  const result = yield* next(e)
  if (result.usage) {
    $.ui.log(result.usage.model + ': in ' + result.usage.input_tokens + ', out ' + result.usage.output_tokens)
  }
  return result
})
```

The check on `result.usage` skips a result that reports no counts. Subagents' requests run the hook too and have `e.agentId` set.